**Q: My Zoom server-to-server token response has no refresh token in it. Did I misconfigure something, or which flows actually get one?**

A missing refresh token is expected there. According to the OAuth flows guide of the Zoom plugin in Anthropic's knowledge-work-plugins repository, Server-to-Server (S2S) OAuth issues no refresh token, and neither does the Chatbot flow. In both, the app requests a new access token when the current one expires.

A refresh token is a longer-lived credential used to obtain new access tokens. Zoom issues one in the two flows where a user authorizes the app: User OAuth and Device Flow. The guide gives its lifetime in both as "~90 days (commonly)", so about 90 days is the usual figure and not a guaranteed one.